One helper function adds beta flags to every Claude request in a meeting-notes app, always as a header. It works on one AWS route, and the developer is unsure it is right for the others, or that a newly announced beta even exists on them.

Where the flag goes depends on the offering:

| Offering | Where betas are named |
| --- | --- |
| Claude Platform on AWS | `anthropic-beta` headers |
| Bedrock `bedrock-mantle` | `anthropic-beta` header |
| Bedrock `bedrock-runtime` | `anthropic_beta` field of the InvokeModel request body |

Availability differs as well. Claude Platform on AWS passes betas through and typically receives features on the same day as the Claude API, subject to some feature limitations. The two Amazon Bedrock offerings follow Bedrock's release schedule and accept only the betas that Bedrock supports. For the earliest access, the app should use Claude Platform on AWS.